"How the Claude Code team does code review," a webinar Anthropic scheduled for November 18, 2026, includes among its announced topics how to scale human approval by risk. The approach uses tiers, or levels of approval, and Anthropic's description says those tiers are "set by the change rather than the author." What is being changed determines the tier, and who wrote it does not.